**Naming the interpreter directly in console helper scripts for Claude Code**

On macOS and Linux, Claude Code in the terminal checks that the developer can't alter a helper script's interpreter before it runs a script from the Enterprise Admin Console, whether the **Helper script** or the **OTLP headers helper script**. Administrators writing such a script should point straight at the interpreter by its complete path and avoid this form:

```bash
#!/usr/bin/env
```

The script should open instead with a full-path `#!` line such as `#!/bin/bash`.